Dana maintains a tool for a catering company that asks Claude to shorten recipes for kitchen cards. Recipes are full of commands such as "chop the onions," and her own directions sit right above them in the same block of text. She wants her directions set apart from the recipe.

In a prompt on Claude Platform, the instructions count as a part, so they can have their own pair of XML tags. These are labels in angle brackets, with an opening tag before the part and a closing tag with a slash after it. Dana uses `<instructions>` and `</instructions>`:

```python
prompt = f"""<instructions>
Shorten this recipe to fit on a kitchen card.
</instructions>

<recipe>
{recipe}
</recipe>"""
```

This Python string gives her request one pair of tags and the document another, which helps Claude tell what it is asked to do from what it is asked to read.